Scripting with Claude Code gives plain-text output whether or not screen reader mode is on, so a VoiceOver or NVDA user has nothing extra to enable for it. Screen reader mode exists to replace boxes, progress animations and in-place redraws with linear text, and it leaves scripted runs of this kind as they are. The mode that serves this purpose is non-interactive mode, selected with the `-p` flag.